**A proxy allowlist that blocks one stream**

Behind an API gateway that forwards only approved paths, a warehouse-scheduling app streams whole sessions without trouble, yet following a single subagent never connects. The developer had written the gateway rule by copying the SDK method name, so it expects `/threads/{thread_id}/events/stream`.

That guess is not the path Claude Managed Agents (beta) uses. A session thread is the event stream of one subagent in a multiagent session, and its SSE path is shaped differently from the session's:

```http
GET /v1/sessions/{session_id}/events/stream
GET /v1/sessions/{session_id}/threads/{thread_id}/stream
```

The session-level stream ends in `/events/stream`. The thread stream ends in `/threads/{thread_id}/stream`, with no `events` segment. The word `events` does appear in the Python and TypeScript method, `client.beta.sessions.threads.events.stream`, which explains the mix-up. The gateway rule should match the second path above and pass along `anthropic-beta: managed-agents-2026-04-01`, `anthropic-version` and the API key.